A university IT technician, Amara, is moving a lecture-capture page into a subfolder of the department's site, behind a reverse proxy. The page, which works with Zoom Realtime Media Streams (RTMS), loads its session list with `fetch('/api/sessions')`, and she wonders whether that line can stay.

It cannot. The Zoom plugin in Anthropic's knowledge-work-plugins repository says in its RTMS quickstart that API calls must use relative paths when the app is deployed behind a proxy with a path prefix such as `/my-app/`. A URL beginning at the site root leaves the prefix out. The quickstart derives a base from the page's own path:

```javascript
const basePath = window.location.pathname.replace(/\/$/, '');
fetch(`${basePath}/api/sessions`);  // NOT fetch('/api/sessions')
```

The `replace` call strips a trailing slash, so a page at `/my-app/` yields `/my-app` and requests `/my-app/api/sessions`.